**Matching numerator to denominator in Claude API rate arithmetic**

A per-token rate is a fraction with money on top and tokens below, and it means something only when both parts describe the same traffic. An organization that has Usage and Cost Analytics API reports but cannot consult Anthropic's Pricing page can build that fraction itself. The numerator is an amount in cents from `GET /v1/organizations/analytics/cost`. The denominator is a token count from `GET /v1/organizations/analytics/usage`. Three kinds of agreement keep them aligned.

**Agreement in time.** The two reads cover an identical range that starts and ends on UTC midnights. Each endpoint returns its own `data_refreshed_at`, and the earlier of the two is the latest permissible `ending_at`.

**Agreement in category.** Each read is grouped by `model` and `service_tier`. Three further dimensions, `context_window`, `speed` and `inference_geo`, are added wherever prices differ by them, and they are added to both reads.

**Agreement in token kind.** A `/usage` row carries separate fields such as `uncached_input_tokens`, `cache_read_input_tokens` and `output_tokens`. The `/cost` read takes one more grouping, `token_type`, and each value that comes back is the name of the `/usage` field that supplies the divisor.

| Grouping | `/cost` | `/usage` |
|---|---|---|
| `model`, `service_tier` | always | always |
| `token_type` | always | not grouped |
| `context_window`, `speed`, `inference_geo` | where prices differ | where prices differ |

Two exceptions limit the method. Rows in the `priority` tier are dropped because their token cost reads zero, and a rate for a model whose prices change with prompt length needs a check against the Pricing page first.